Porting a Claude Message Batch (asynchronous Messages API requests) to the beta service in Go changes the messages as well as the outer structs. An ordinary batch request lists its conversation as `[]anthropic.MessageParam` inside `MessageBatchNewParamsRequestParams`. Once the batch goes through `client.Beta.Messages.Batches` to use a beta feature, the per-request struct is `BetaMessageBatchNewParamsRequestParams`, whose `Messages` take a different element type.

```go
var ordinary []anthropic.MessageParam // non-beta batch
var beta []anthropic.BetaMessageParam // beta batch
```

The Go SDK names that element type `BetaMessageParam`.